**Pull request description: turn on thinking for the travel-booking assistant (Claude API, Claude Sonnet 5.6)**

**Purpose.** The assistant calls flight and hotel tools in a loop. This change lets Claude reason before it answers, a feature called thinking, which can run alongside tool use.

**Request.** Thinking is set through the `thinking` request field:

```json
{
  "model": "claude-sonnet-5-6",
  "thinking": {"type": "adaptive", "display": "summarized"}
}
```

The effect of each value in this field is particular to the model. Anyone changing `model` should first read `capabilities.thinking.types` from the Models API to see what the new model accepts.

**Loop.** A tool loop with thinking has blocks that our application sends back to Claude. The old code rebuilt assistant messages from their text. The new code stores each assistant turn unchanged and resends it, `redacted_thinking` blocks included, because a thinking block cannot be written by hand.

**Interface.** The chat window follows Anthropic's example "Streaming thinking summaries": the summary of Claude's thinking appears as it arrives, and the answer comes after it. On Claude Sonnet 5.6, each summary arrives once the reasoning has ended, so the stream stays open and our proxy resets its timer on every event. This model may also return an empty block with `"summarized"`, in which case the summary panel stays hidden. Thinking titles could show what Claude is working on in place of summaries, but they are in beta (`thinking-display-titles-2026-12-01`), come only with streaming requests, and are not given to every block, so they are left for later.

**Reviewer focus.** Three further aspects of thinking in a tool loop need a second look:
- changes our code makes in the middle of a turn
- our tool choice setting
- where in the loop thinking appears (the parser now picks blocks by `type`)